**Which memory version is the current one?**

*I'm looking at the versions of a memory in the Claude API and expected a field saying "this is the latest". I can't find it. How do I tell?*

You won't find one, because memory versions in the Claude API's beta memory stores have no flag that marks the latest. The answer lives on the memory object. Its `memory_version_id` field, a `memver_...` value, is the ID of the memory version that holds the memory's current content.

Read `memory_version_id` from the memory, then compare it with the IDs of the versions you have. The version whose ID matches is the current one. The response from Create a Memory (`POST /v1/memory_stores/{memory_store_id}/memories`) includes this field as well.